Blocked for days on a Model Context Protocol (MCP) design dispute, Imani has typed a message that says only, "Can someone look at this thread?" She is about to send it to the Maintainer in scope.

MCP's escalation procedure asks for more, in three steps. First, Imani documents the decision, the options considered and the points of disagreement. Second, she presents that write-up to the escalation authority, meaning the role that MCP assigns to her type of issue, with a clear ask. For a technical disagreement in a pull request, that authority is first the Maintainer in scope. Third, the authority responds in one of three ways: it gives binding guidance, asks for more information, or escalates further.

Imani replaces her one-line message with a summary of both approaches, the exact point where the reviewers differ, and a request to choose between them.